**The terms for Enterprise Frontier Safeguards are accepted, but we never connected any storage of our own. Are we getting zero retention yet?**

Not through EFS. Enterprise Frontier Safeguards (EFS), the beta Zero Data Retention offering for eligible organizations, requires a bucket that you own, because that bucket is where Sealed Safety Data (prompts, responses, and model reasoning, encrypted in Anthropic's format) gets written. A Claude Platform workspace that remains on Anthropic-managed storage is not on EFS. The reason is that Anthropic stores copies of that workspace's prompts and responses. Those copies are encrypted, but Anthropic is still the one holding them. To put the workspace on EFS, set up customer-owned storage by following the EFS setup guide for your platform.